**An empty error thrown by a Claude Code mod's `Client`**

Code like `throw new Error()` gives Claude Code no reason to show when a mod's `Client` fails. Releases earlier than v2.1.289 printed just `Error` as the reason. From that version, the line shown where the `Client` would be reads like `my-mod: Client client/spinner.js: the module failed without a message`. To get a useful reason, find the throwing statement in the `Client` and give its error a message, which Claude Code then shows in the line.